Early access to a new Claude model, as Anthropic described it in a February 9, 2026 article, goes to a small group of customers days before the model goes live. These customers work with pre-production research models and test them against real workloads. They are trying to learn three things: what the model is great at, where it breaks, and whether it is ready to ship to their own users the moment Anthropic launches it publicly.